**Pending queue never shrinks. Job lists increase requests, then POSTs each new cap to `/v1/organizations/spend_limits`. What's wrong?**

Your job changes caps without resolving anything. In the Spend Limits API for Claude Enterprise, `POST /v1/organizations/spend_limits` has one effect: it writes the per-user override, meaning the individual cap on that member. The increase request, which is the member's ask for a higher limit, is a separate resource that this endpoint doesn't touch. It stays pending, and your next run lists it again.

Requests are resolved through their own endpoints: `POST /v1/organizations/spend_limit_increase_requests/{id}/approve` or `POST /v1/organizations/spend_limit_increase_requests/{id}/deny`. Approving also writes the override, so it can replace the direct write in your job. All of these POST calls need an Enterprise Admin API key with the `write:spend_limits` scope.